The plugin, version and marketplace IDs in Compliance API Activity Feed events are identical to the IDs that the Plugins API returns for a Claude Enterprise organization. A plugin ID taken from an event can be compared directly with one from `GET /v1/organizations/plugins`. One caution concerns marketplaces: an event can name a marketplace that the Plugins API does not list, such as a marketplace of plugins that Anthropic publishes.